Searching the whole disk for `.crt` files turns up dozens of results on the virtual machine where a catering company runs its Claude Enterprise MCP tunnel with Docker Compose. The developer only wants to learn which certificate authority (CA) this install uses for the menu-costing server.

No search is needed. On release 3.0.0 or later, a Docker Compose install without your own server certificate keeps the CA certificate at `data/ca.crt` in the deployment directory. From that directory, on the first host if you added hosts, run:

```bash
sudo cat data/ca.crt | openssl x509 -noout -fingerprint -sha256 | cut -d= -f2 | tr -d : | tr A-F a-f
```

The 64 hexadecimal characters identify the CA under **Certificates** on the tunnel's page. An install with your own server certificate fingerprints the CA that signed its deployed `tls.crt` instead. Before 3.0.0, ask your Anthropic account team, and revoke no certificate until then.